The message after a deny in an Inference hooks file check (beta, Claude Enterprise) usually has two parts: the `deny_reason` from the organization's AI security server, then the organization's custom blocked prompt message. Some screens and older versions of the apps can show a general error or no text instead. The refused claude.ai upload isn't sent, and the member might need to remove the file before sending what they typed.